**Searching Confluence Cloud when the rest of the work uses v2**

A client that reads Confluence Cloud pages through v2 still needs the older API to search, as there is no v2 search. The combination works because both versions return the same numeric IDs: an ID found by a v1 search can go straight into a v2 read such as `GET /api/v2/pages/{id}`. Anthropic's confluence-api skill (claude-tag-plugins repository) says the two may be mixed freely, with the searching done in v1 through CQL, Confluence's search query language.